The name `session.thread_created` suggests a new subagent, but this Claude Managed Agents webhook has two triggers. In a multiagent session it fires when the coordinator opens a new subagent thread. It also fires when the session's advisor is being consulted. A handler should not assume from the event type alone that a subagent was started.